**The AWS identity that reads secrets for the self-hosted Agent Proxy**

The AWS identity of Claude Code's self-hosted Agent Proxy is what reads AWS Secrets Manager. On a VM it is the instance profile, unless another source supplies an identity. In Kubernetes, give the proxy's pod its own IAM role through EKS Pod Identity or IAM roles for service accounts (IRSA). The identity needs `secretsmanager:GetSecretValue` on those secrets alone, and `kms:Decrypt` on a customer managed key. Any process on the VM can use that identity, so for `aws-secretsmanager:` material, grant it nothing else.